**The five-step preparation for a new model**

Preparation for a model change on Claude Managed Agents (beta) has five steps, all done before you update the agent:

1. Check access: the workspace can use the model, has high enough rate limits, and meets any data retention requirement.
2. Review prompts with the new model's prompting guide.
3. Handle refusals.
4. Check your progress updates.
5. Test on a copy of the agent, comparing results, cost and latency.